Error recovery for a streamed Claude Messages API request on Claude 4.6 and later models follows a capture-and-resume pattern in three steps. First, the client keeps every piece of content that arrived successfully before the failure. Second, it builds a new API request, called the continuation request, whose user message holds that partial response and asks the model to carry on. Third, it streams the remainder from the point of interruption. The pattern does not apply to streams using structured outputs or strict tools: their partial output is discarded, and the request is sent again.